Two side-by-side boxes on a private equity analyst's slide use different text sizes, one at 12 points and one at 14, and he is unsure which should give way. The pitch-deck skill in Anthropic's Pitch Agent plugin, from the anthropics/financial-services GitHub repository, has a four-step font verification process in its formatting standards that settles the choice.

Begin by identifying all text boxes at the same hierarchy level. Check the font size of each box. If any box differs, adjust all of them to match. As for which size wins, default to the larger size if the content fits; otherwise use the smaller size consistently. The analyst would try 14 points in both boxes, and if the fuller box cannot hold its text, set both to 12. The process serves the skill's rule that same-level boxes use identical font sizes.